**Exercise with solution: refuse a paused install command**

*Problem.* A Claude Managed Agents (beta) session with ID `sesn_011CZkZAtmR3yMPDzynEDxu7` emits the event below, shown without its timestamp. (a) Explain why the call paused and name the other route to the same outcome. (b) Refuse it with the Python SDK and tell the agent why. (c) Describe what the agent receives. (d) Say what happens if the same reply targets an event whose outcome is `allow`.

```json
{
  "type": "agent.tool_use",
  "id": "sevt_011CZkZcNqT9bT4Xuw6Zr3Mo",
  "name": "bash",
  "input": {"command": "pip install -r requirements.txt"},
  "evaluated_permission": "ask",
  "evaluation": {"type": "always_ask"}
}
```

*Solution (a).* `evaluated_permission` holds the outcome, and the `type` in `evaluation` names the policy behind it. Here the policy is `always_ask`, which holds each call for approval. The second route to `ask` is the `auto` policy when the server reaches no determination. MCP and custom tool calls surface similarly, as `agent.mcp_tool_use` and `agent.custom_tool_use`. A parser for these events should survive an `evaluation` `type` or `reason_code` it doesn't know.

*Solution (b).* Send a `user.tool_confirmation`, copying the event's `id` into `tool_use_id`:

```python
client.beta.sessions.events.send(
    "sesn_011CZkZAtmR3yMPDzynEDxu7",
    events=[
        {
            "type": "user.tool_confirmation",
            "tool_use_id": "sevt_011CZkZcNqT9bT4Xuw6Zr3Mo",
            "result": "deny",
            "deny_message": "Do not install packages. Use the ones already present.",
        },
    ],
)
```

The first argument is the session ID. An approval has the same shape with `"result": "allow"` and the `deny_message` line removed.

*Solution (c).* The command is never executed. The agent gets a tool result reporting that the call was rejected, with the `deny_message` text included.

*Solution (d).* The API returns a 400 error, because a confirmation is valid only for an event whose `evaluated_permission` is `ask`.